**Stopping headless Claude Code sessions from reloading edited mods**

An edit to a mod's files under `.claude/skills` is picked up by a headless Claude Code session, which reloads the mod. Version 2.1.321 introduced this on November 9, 2026. For a headless run that should not reload mods when their files change, Claude Code offers an off switch in the variable `CLAUDE_CODE_PLUGIN_DIR_WATCH`:

```
CLAUDE_CODE_PLUGIN_DIR_WATCH=0
```